A developer building a meeting assistant wants Claude to save notes from Monday's call so that they are available on Thursday. The memory tool on the Claude API fits this goal: it lets Claude keep files under `/memories` that persist between conversations. The tool is client-side, which means that Claude only requests each file operation and the application's handler carries it out.

To save new notes, Claude sends the `create` command, with the location in `path` and the contents in `file_text`:

```json
{
  "command": "create",
  "path": "/memories/notes.txt",
  "file_text": "Meeting notes:\n- Discussed project timeline\n"
}
```

The handler writes the file and returns a `tool_result` block. The recommended success string is `"File created successfully at: {path}"`, so this call would return `File created successfully at: /memories/notes.txt`.